**How to create a restricted Claude Managed Agents agent with cURL**

This procedure creates an agent on `claude-opus-5-6` that keeps the built-in toolset but has no `bash`, `web_fetch` or `web_search`. It uses raw HTTP against the Claude Managed Agents beta.

1. Export your key as `ANTHROPIC_API_KEY`.
2. Send four headers: the JSON content type, the API key, the API version `2026-10-21`, and the beta value `managed-agents-2026-04-01`.
3. Add one `agent_toolset_20260401` object to `tools`. Leave tools on in `default_config`, the object of toolset-wide defaults.
4. In `configs`, the list of per-tool settings, name only what you want removed.

```bash
curl -X POST https://api.anthropic.com/v1/agents \
  -H "Content-Type: application/json" \
  -H "x-api-key: $ANTHROPIC_API_KEY" \
  -H "anthropic-version: 2026-10-21" \
  -H "anthropic-beta: managed-agents-2026-04-01" \
  -d '{
    "name": "Restricted Agent",
    "model": "claude-opus-5-6",
    "tools": [
      {
        "type": "agent_toolset_20260401",
        "default_config": { "enabled": true, "permission_policy": { "type": "auto" } },
        "configs": [
          { "name": "bash", "enabled": false },
          { "name": "web_fetch", "enabled": false },
          { "name": "web_search", "enabled": false }
        ]
      }
    ]
  }'
```

Two details deserve a check before sending. The web tools occupy two lines in `configs` because fetching and searching are configured independently; a single line switches off only the tool it names. The permission policy is written as an object, `{ "type": "auto" }`, and it lives inside `default_config`. With `auto` in force, a tool call may stop and wait for your approval, so the code that drives the session needs to be ready to answer. For runs that nobody is watching, the answer to a paused call is `deny`.

The response includes the agent's `id`, such as `agent_abc123`, which you then pass when starting a session.